The ID `claude-fable-5-2` refers to Claude Fable 5.2, a model built for demanding reasoning and long-horizon agentic work. Among the models that every customer can use, it is Anthropic's most capable. Consider starting with it on Claude Platform when the application needs the highest available capability. Typical cases are agent sessions that run for hours, multistep deep research, and analysis carried all the way through to a finished document, spreadsheet, or deck.